**Q: My nightly Claude Code review task apparently did nothing last night. Do I have to dig through logs myself?**

No, as long as you run Claude Code v2.1.227 or later. The `/schedule` command accepts plain-language questions about the run history of a cloud scheduled task (formerly a routine, and currently in research preview):

```
/schedule why did my nightly review do nothing this morning?
```

Claude lists the task's recent runs, each with its status and a link that opens the run on the web. It also reads a run's log and explains what happened, including tool errors, permission denials and the final result. Earlier versions of Claude Code don't support these run history questions.